A game studio has several servers running self-hosted Claude Managed Agents for its level-testing agents. They were installed a while ago, and an engineer now wants warning emails about risky sessions. Her plan is to paste mail settings into the configuration and be done by lunch.

An upgrade comes before the mail settings. The emails come from risk detection, the feature that runs a daily check for high-risk sessions and can pause an agent. Setting up email on self-hosted Claude Managed Agents requires a release that includes risk detection.

The requirement covers the whole deployment: every server is upgraded first. With several servers, she moves all of them to a release that includes risk detection. Then she adds the SMTP server to the settings file, sets the password, and restarts.